**`prompt_text` on the OpenTelemetry `user_prompt` event**

`prompt_text` is a field that Claude Code 2.1.287 (October 1, 2026) added to its OpenTelemetry `user_prompt` event. It is a copy of the event's `prompt` field, provided for backends that nest dotted keys. Because the two fields carry the same content, `prompt_text` should be dropped or masked in every place where `prompt` is dropped or masked.